Looking for a refused upload after the fact turns up nothing in storage, since a refused file is never stored. The records of the check won't identify it by name, label or content either, and both the file and the frame sent to the AI security server are not retained by the check past the verdict. These rules apply to file checks, the beta part of Inference hooks for Claude Enterprise that covers some uploads on claude.ai.